**The pipeline that pretends to be Priya**

A sports-statistics site generates match recaps with the Claude API from an automated pipeline. Priya set it up two seasons ago using a credential she made for her own experiments. She has since moved to another project, and the team wants the pipeline to have an identity that isn't hers.

A **service account** fits this need. In a Claude Console organization, the kind used for building with the Claude API, a service account is an identity for a program instead of a person. Code acts as a service account in either of two ways:

- It uses Workload Identity Federation.
- It uses a service account key.

The team sets up a service account for the recap pipeline and switches the code to one of those two methods. From then on, the pipeline acts as the service account when it calls Claude.